**Q: I recall the Webex Suite MCP for Claude having separate tools for recordings and for transcripts. Am I remembering that properly?**

Yes, you are. The Webex Suite MCP, listed in the Claude marketplace as Webex for Claude, includes both `webex-list-recordings` and `webex-list-transcripts`. They sit among its meeting-related tools, which also include `webex-list-meetings`, `webex-get-meeting-status`, `webex-get-meeting-summary` and `webex-manage-meeting`. The listing describes the meeting features as viewing upcoming and past meetings, checking who attended and their status, creating or updating a meeting, getting summaries, and accessing recordings and transcripts. Vidcast videos have a transcript tool of their own, `vidcast-get-video-transcript`.